**Q: I'm getting a new laptop. My Claude slide decks will come along in the data zip file, right? This is Claude Desktop on Claude for Government.**

They won't. Designs and decks made with Design and Slides (beta) in Claude Desktop for Claude for Government are kept on your computer and are available only there. The zip file that moves your data to another computer leaves them out.

Before you switch, export each one you want to keep. Open the design or deck and click **Export**; on Claude Desktop versions earlier than 19.9903.0, click its title first. Designs export as a web page (HTML) or a PDF, and decks export as either of those or as a PowerPoint file.